# The run1-toml Translation Rulebook

The GitHub repository anthropics/code-migration-kit-with-claude-code keeps a file, examples/run1-toml/RULEBOOK.md, titled "Translation Rulebook — Python (toml 0.10.2) → TypeScript". It survives from the kit's first dogfood run, which migrated toml 0.10.2, an MIT-licensed PyPI package by uiri and contributors that was analyzed and never vendored. The rulebook is a preserved run artifact, not a runnable demo.

Its meta-rule decides what the document contains: "if two agents could answer a question differently, the answer goes in this file." Translating agents are told to read the whole rulebook before writing any code. Inside the translation loops it is read-only. An agent that wants a change queues an amendment and never applies it itself; the human or orchestrator applies amendments at gates.

The posture it sets is structure-preserving, summed up as "You are translating, not improving." Each .py file becomes one .ts file with the same function and class boundaries and the same control flow. The first pass aims at behavioral fidelity, not performance, so a translation known to be slow is marked PERF(port): and the agent moves on.

The rulebook also adopts what it calls the "CHEAP-REFEREE VARIANT". The TypeScript compiler, tsc, runs inside the loop in strict mode, and a draft that does not typecheck is not done. This takes the place of the "don't run the compiler" rule and is described as a documented Step 4 dissolution for cheap typecheckers.